**Q: I'm just starting on the Claude Platform. What are the code execution tool and the memory tool each for?**

A: Code execution gives an agent a sandbox in which to run code during a conversation. Agents can use it to filter context, analyze data or perform calculations. Memory handles information that should last beyond one conversation: it stores and retrieves information across conversations through a persistent file directory, so an agent can retain context without keeping everything in the context window. Anthropic made both tools generally available on the Claude Platform on February 17, 2026, to help agents with token-intensive tasks.